A `tab_opened` entry tells the Claude API that a browser use tool (`browser_toolset_20260801`) call opened a tab. It goes in `state_changes`, the side-effect list of the `browser_state` block, once for each opened tab that remains open when the call completes. Its `tab_id` must appear in `tabs` as well, and download events share the same list.

```json
{
  "type": "browser_state",
  "tabs": [
    { "tab_id": "tab-1", "title": "Documentation", "url": "https://example.com/docs", "active": true },
    { "tab_id": "tab-2", "title": "Pricing", "url": "https://example.com/pricing" }
  ],
  "state_changes": [{ "type": "tab_opened", "tab_id": "tab-2" }]
}
```